Leo has already allowed cloud sessions to use his Mac in Claude Desktop's settings, and now he's hunting for a way to attach the machine to a task in Claude Code.

The connection starts with a request. He opens a new Claude Code cloud session and sends something like "Run the Xcode build on my Mac". If Claude asks whether he trusts the session's repositories, he checks the list and confirms. Claude next asks to use a folder on his computer, and he selects **Allow**. Before doing so he should know that Claude can reach files outside that folder, and that the session can no longer be shared, even after disconnecting.

When the build work is finished, on claude.ai or in Desktop, Leo selects his computer's label at the top of the session and then the **Disconnect** button.